**Seeing which requests got throttled**

*Some of our Claude API calls seem to be getting turned away when we're busy. Does the Console show that anywhere, or do I have to rely on my own logs?*

The Claude Console shows it. The Usage page at platform.claude.com/usage includes rate-limited requests, where you can review the requests that were blocked because they hit rate limits. That lets you check whether rate limiting explains the failures you see at busy times. The same page has a separate rate limit use section that compares input and output tokens per minute with your limits, which is a useful next stop. Users with the Developer, Billing, or Admin role can view the page.